# Questions and answers: references and concentration in the drift-analysis flags

**Which document is this about?** It is the template `skills/portfolio-rebalance-review/templates/drift-analysis.md` in Claude for Financial Advisors, a plugin from Anthropic that is published as a reference implementation and is not actively maintained.

**What does its Flags section list?** There are six entries, in this order: band breaches, cash drag, concentrated positions, style drift within an asset class, reference on file, and open data-quality items.

**What is a reference?** A reference is what the household's figures are measured against, as named in the document's Data Note. The options there include a dated IPS (investment policy statement), an assigned model, target bands supplied by the advisor and "no stated reference on file".

**When does a position count as concentrated?** The review flags positions above 10% of the household. For each one, the entry gives the position, its percentage and where it is held.

**Is a flagged position automatically outside the reference?** No. The entry separately states whether the position is within or outside the reference. Where there is nothing to measure against, it says "no stated reference on file". If no position passes the threshold, the entry is "none".

**How does a reader learn whether an IPS exists?** The "Reference on file" flag answers that. With an IPS, it shows the date of the last review against the firm's cadence. Otherwise it reads "no IPS or stated risk tolerance on file — figures above are against [the reference] only", with the reference named in place of the bracket.